Phrases such as "shared with the team," "posted," "published to the plant" and "scheduled" are off limits when a skill reports on a plant dashboard. The page is private until its owner shares it in claude.ai, and no skill performs that step or claims it has happened. These instructions come from `live-dashboard.md`, the shared file governing live dashboards in Anthropic's Claude for Manufacturing plugin.